**Reconnecting the GitHub connector**

The GitHub connector, listed among your Claude connectors at https://claude.ai/customize/connectors/yours, can be disconnected and connected again when repositories still don't appear for Code Review for Claude Code (Team and Enterprise plans). Which repositories the Claude GitHub App can access is managed separately, on GitHub's side. If the issue persists, contact Anthropic's Support team and provide your organization name and your GitHub organization name.